**Must I move to the exact replacement Anthropic names?**

*Our Claude model was just deprecated. Is the suggested successor mandatory, and can we leave the swap for the final week?*

You have a choice of target: the recommended replacement or any other active Claude model, meaning one that is fully supported. What matters is that all usage has moved before the retirement date, because requests fail once the model is retired.

The final week is too late to start. Anthropic advises testing your application thoroughly with the newer model well ahead of the retirement date, so you can measure how it performs on your own tasks, and updating your code to the replacement as soon as possible. Check Anthropic's deprecation documentation regularly for updates, use the migration guides for specific instructions, and contact the support team if you need help.